Porting a working cURL script to Go, a developer at a community-theater ticket kiosk vendor deletes all the hand-written headers, reasoning that the SDK takes care of them. That is true for some of his calls and false for others.

His script manages customer-owned storage in the Enterprise Frontier Safeguards (EFS) beta, which stores a workspace's Sealed Safety Data in an Amazon S3 bucket in your own cloud account. The Go SDK sends the credential and the `anthropic-version` header for him. It also adds `anthropic-beta: efs-2026-10-01` on External Storage requests, which deal with Anthropic's record of the bucket. Workspace requests that set `inference_data_privacy`, meaning attach and detach, don't get the beta header, so he passes `efs-2026-10-01` to the SDK himself. The other SDKs and the `ant` CLI split the same way; in the CLI the flag is `--beta efs-2026-10-01`.